**Chrome, Edge or Firefox on desktop: who gets a virtual background**

Three desktop browsers (Chrome, Edge and Firefox) are the ones to require, SharedArrayBuffer should be confirmed as enabled through COOP/COEP headers, and people on Safari go without. Those are the recommended conditions for offering virtual backgrounds in an app built on the Zoom Meeting SDK for Web. They are set out by the partner-built Zoom plugin for Claude, in the browser-support reference kept in the `anthropics/knowledge-work-plugins` repository.